**How do I give Claude a new instruction mid-conversation without editing the system prompt and losing preserved thinking?**

Append the change to `messages` and leave the top-level `system` and `tools` alone. The same approach works for changing which tools are available. On models with preserved thinking, such as claude-sonnet-5-6, the prefix check compares earlier thinking blocks with the conversation that produced them, and altering `system` or `tools` can make that check fail. Appending the change avoids touching either one.

If the conversation has a compaction block (Claude API compaction, beta header `compact-2026-09-04`), position matters. Put the change in a `role: "system"` message directly after your new `user` message, not before or between the turns you kept after the block.